Setting boundaries for AI use in learning is something students think about before they engage with AI in the AI Fluency for Students course on Claude Academy. Alongside those boundaries, they note their academic hopes for AI, their concerns about bringing it into their studies, and their prior experience with AI tools. The course's self-reflection exercise collects these four questions in the area titled AI experience and goals.